Microsoft Entra ID, formerly called Azure Active Directory, can serve as the identity provider for single sign-on (SSO) to Claude. The integration applies to three kinds of Claude accounts: Team plans, Enterprise plans, and Console organizations. One extra condition applies to Console organizations, which must have a parent organization before Entra ID SSO can be set up for them.